**Q: After moving to Claude Platform on AWS, our API spans lost `server.address` and `url.full`. Bug? Which URL attributes should be there?**

It isn't a bug. API spans (OpenTelemetry spans that the Claude API emits) for requests sent through a cloud platform, such as Claude Platform on AWS, don't have `server.address`, `server.port`, or `url.full`.

Request spans from the Claude API and the Anthropic SDK otherwise describe the URL with these attributes:

- `server.address`: the host, for example `api.anthropic.com`
- `server.port`: the URL's port as an int, or the scheme's default port when the URL has none
- `url.scheme`: for example `https`
- `url.path`: for example `/v1/messages`
- `url.query`: only the query parameters that the endpoint defines, absent when there are none
- `url.full`: the request's URL